"A picture is worth 1000 tokens" is the reason given for having Claude take screenshots of an interface and review them, provided its environment supports screenshots. The practice belongs to a broader instruction that Claude should critique its own design work as it builds. Both the phrase and the instruction appear in the frontend-design skill, which Anthropic publishes as part of the Frontend Design plugin in claude-plugins-official.